**Q: We already push a configuration profile for Claude Desktop, and a few Windows machines have a Claude Code registry policy under `HKCU`. Do those count as "managed settings" that would block the Enterprise Admin Console?**

Neither one counts. For Claude Code, a computer's managed settings are Claude Code settings deployed as a `managed-settings.json` file, an MDM profile on macOS, or a registry policy on Windows. The configuration profile that you deploy for Claude Desktop is outside that definition.

A registry policy under `HKCU` is also excluded. When a developer signs in to your Claude Desktop third-party (3P) organization from Claude Code, the sign-in replaces that policy's settings. The one exception is the policy's retention period, `cleanupPeriodDays`, which the sign-in leaves in place.